**Before and after: getting an API key out of a Claude Managed Agents prompt (TypeScript)**

**Before.** An agent's system prompt contained a Linear API key and told the agent to call Linear with it. Managed Agents stores prompts and user messages in the session's event history. They come back from `events.list()` and go into compaction summaries, so the key stayed persisted and readable via the API for the life of the session. Moving it to a user message would have changed nothing.

**After.** The key lives only in the orchestrator, the process that reads the session's SSE stream. The agent template describes a tool and holds no credentials:

```ts
tools: [{ type: 'custom', name: 'linear_graphql', input_schema: { /* query, vars */ } }]
```

The orchestrator watches for the agent's request, makes the call and returns the output:

```ts
for await (const event of stream) {
  if (event.type === 'agent.custom_tool_use' && event.name === 'linear_graphql' && event.evaluated_permission === 'allow') {
    const result = await linear.request(event.input.query, event.input.vars) // host's key
    await client.beta.sessions.events.send(session.id, {
      events: [{
        type: 'user.custom_tool_result',
        custom_tool_use_id: event.id,
        content: [{ type: 'text', text: JSON.stringify(result) }],
      }],
    })
  }
}
```

Three checks guard the call: the event type, the tool name and an `evaluated_permission` of `allow`. Requests that arrive as `ask` or `deny` are not covered here and take their own handling. In the reply, `custom_tool_use_id` repeats the ID of the `agent.custom_tool_use` event, which ties the result to the request. The container supplies a query and receives serialized JSON, and it never sees the key.

For a cloud environment, check first whether a vault `environment_variable` credential fits; self-hosted sandboxes don't yet support that credential.